Suppose a team compares Amazon Bedrock, Amazon Bedrock (bedrock-runtime), Claude Platform on AWS, and Microsoft Foundry (hosted on Azure) for turns that run across several requests. With Claude Sonnet 5.6, two of the four qualify: Claude Platform on AWS and Microsoft Foundry (hosted on Azure). With Claude Opus 5.6, the choice among them narrows to Claude Platform on AWS. The two Bedrock offerings list neither model for this beta, which is named Resumable Messages and uses a resumption token.